**I'm new to this. Once my callback has traded the Zoom code for tokens, I should save both of them for that particular user, right? And what happens if the trade fails?**

Right. The User Authorization OAuth callback example in the partner-built Zoom plugin's OAuth guide reads both `access_token` and `refresh_token` from the token response and stores them securely, meaning encrypted, per user:

```javascript
const { access_token, refresh_token } = response.data;

// Store tokens securely (encrypted) per user
await saveUserTokens(req.session.userId, {
  access_token,
  refresh_token
});

res.send('Authorization successful!');
```

All of this sits in a `try` block together with the POST to `https://zoom.us/oauth/token`. If the exchange throws an error, the `catch` block answers HTTP 500 with the message "Token exchange failed" by calling `res.status(500).send('Token exchange failed')`.